An undergraduate doing a summer project in a cancer lab tries to start a container on the lab's Linux machine and is told that permission is denied. The software is installed, and he cannot see what he missed.

The installation guide of the nextflow-development skill, part of Anthropic's bio-research plugin, lists "Docker permission denied" among its common issues. Its fix is to add the user to the `docker` group:

```bash
sudo usermod -aG docker $USER
# Log out and back in
```

`$USER` stands for the account that is running the command, so the student runs it while logged in as himself. The fix has a second step: he logs out and back in afterwards. The same command appears in the guide's Linux setup for Docker, so it may simply be a step that was skipped for his account.